A freelance integrator has written a helper that puts the same analytics prefix in front of every reporting call. It builds correct addresses for ten calls, but the one meant to fetch the record of operations comes out wrong.

The cause is a path exception in the Zoom Contact Center API. Operation logs are listed with the operation `listOperationLogs`:

```
GET https://api.zoom.us/v2/contact_center/reports/operation_logs
```

In the Contact Center reference of the Zoom plugin for Claude (anthropics/knowledge-work-plugins), this endpoint belongs to the Reports V2 (CX Analytics) tag, a tag being a named group of operations. It is the only endpoint in that tag whose path sits under `/contact_center/reports/`. The other ten, eight datasets and two historical logs, sit under `/contact_center/analytics/`. The integrator fixes the helper by giving this call its own full path.